**`BetaManagedAgentsBedrockSessionListItem`**

`BetaManagedAgentsBedrockSessionListItem` is the shape of each entry in the `data` array returned by the beta List Sessions endpoint for Managed Agents on Amazon Bedrock (`GET /anthropic/v1/sessions`). Its `type` is `"session"`, and its `id` starts with `sesn_` and is at most 64 characters long. The remaining fields are `agent`, `archived_at`, `created_at`, `created_by_me`, `resource_arn`, `resources`, `status`, `title`, `updated_at` and `usage`. `title` is a human-readable name that stays null until set.

```json
{
  "id": "sesn_011CZkZAtmR3yMPDzynEDxu7",
  "agent": { "id": "agent_011CZkYpogX7uDKUyvBTophP", "version": 1 },
  "archived_at": null,
  "created_at": "2026-03-15T10:00:00Z",
  "created_by_me": true,
  "resource_arn": null,
  "resources": [],
  "status": "idle",
  "title": "Claim 2291",
  "type": "session",
  "updated_at": "2026-03-15T10:00:00Z",
  "usage": { "input_tokens": 0, "output_tokens": 0 }
}
```